Claude Academy's use case "Create a volunteer management system" shows Claude returning a volunteer program infrastructure made of four core deliverables. They are a role descriptions document, a complete onboarding guide, a library of communication templates, and a volunteer tracking system built as an Excel workbook. Together the four form a professional volunteer management system that scales as the program grows.